# Decision guide: which AWS variables does your Claude Code setup need?

Claude Code has two separate families of AWS-related environment variables. Names that begin with `ANTHROPIC_AWS_` belong to Claude Platform on AWS, and names that begin with `ANTHROPIC_BEDROCK_` belong to Amazon Bedrock. Choose by the service that you connect to.

## If you use Claude Platform on AWS

* **Always set `ANTHROPIC_AWS_WORKSPACE_ID`.** It is required, and every request carries it in the `anthropic-workspace-id` header.
* **Authenticating with a key?** Generate a workspace API key in the AWS Console and put it in `ANTHROPIC_AWS_API_KEY`. Claude Code sends it as `x-api-key`, and it takes precedence over AWS SigV4.
* **Using a custom region or an LLM gateway?** Set `ANTHROPIC_AWS_BASE_URL`. Without it, requests go to `https://aws-external-anthropic.{region}.api.aws`, and Claude Code resolves the region with the same precedence that it uses on Amazon Bedrock.

```bash
export ANTHROPIC_AWS_WORKSPACE_ID="<your-workspace-id>"
export ANTHROPIC_AWS_API_KEY="<your-workspace-api-key>"
```

## If you use Amazon Bedrock

* **Reaching a custom Bedrock endpoint or routing through an LLM gateway?** Override the endpoint URL with `ANTHROPIC_BEDROCK_BASE_URL`.
* **Changing the Mantle endpoint?** The Amazon Bedrock Mantle endpoint URL has its own override, `ANTHROPIC_BEDROCK_MANTLE_BASE_URL`.
* **Choosing a service tier?** `ANTHROPIC_BEDROCK_SERVICE_TIER` accepts `default`, `flex`, or `priority`.

```bash
export ANTHROPIC_BEDROCK_BASE_URL="https://gateway.example.com"
export ANTHROPIC_BEDROCK_SERVICE_TIER="flex"
```

An export lasts for the current terminal session. To apply these values every time `claude` runs, place them under the `env` key of a settings file such as `~/.claude/settings.json`.